Start and Build are Claude Platform usage tiers that act as minimums for a Claude Console organization linked to an eligible Claude Max, Ultra, or Team plan. Linking moves the organization up to at least the Start tier. When the monthly API credits included with the plan are over $200 USD, the organization moves up to at least the Build tier.